**Model-call logs from the Claude Science desktop app**

Model-call logs are Anthropic's kept records of the requests that the Claude Science desktop app sends to Claude. A request goes out every time Claude responds, over TLS and signed in with the member's Claude account. It carries the conversation so far: the member's prompts, the contents of files Claude has read (PDFs included), code and command output, connector results, images Claude is shown, and recalled memory facts.